"Finetuning Claude 3 Haiku on Bedrock" is a Claude Cookbook tutorial published on August 19, 2024. It shows how to finetune Claude for custom tasks on Amazon Bedrock, using the `boto3` Python library, which it installs first:

```python
%pip install boto3
import boto3
```

The walkthrough has four stages. You prepare a dataset in JSONL format, upload that file to Amazon S3, and launch a finetuning job on Bedrock. Finally, you host the resulting model with Provisioned Throughput and invoke it through the Bedrock API.